The Contacts tab is one of four tabs in the lightweight CRM that the crm-autopilot skill, in Anthropic's Small Business plugin, has Claude build for owners without a CRM. It has eight columns: Name, Company, Email, Phone, Role, First seen, Last contact and Notes. First seen holds a date. Last contact is auto-updated on every logged activity.